Forty-five minutes is the length of the Anthropic session in which attendees follow a live build of a personal weekly digest, starting from nothing, with time for Q&A afterward. According to Anthropic, arriving with connectors ready to connect makes the session most valuable. The webinar with this format is "Building your first workflow with Cowork."